**Claude Code's `--fork-session` flag and cloud sessions**

`--fork-session` is a Claude Code command-line flag for forking a session, and it does not work on cloud sessions. Cloud sessions are the cloud surface that wraps the same Claude Code CLI as the terminal and the Desktop app. Pointing `--fork-session` at one fails with this message, and Claude Code neither opens nor sends anything:

```text
--fork-session can't fork a cloud session, so nothing was opened or sent
```